Two duties fall on application code that stores Claude's notes between conversations. It has to connect the paths Claude names to actual storage, for example database keys or a directory per user, and it has to keep all operations within the permitted directory as protection against path traversal. That directory is `/memories`, the prefix used by the Claude API memory tool on Claude 4 and later models. All memory stays in the application, on infrastructure the developer chooses.